A C++ program on the Zoom Video SDK for Windows gets its `IZoomVideoSDK*` entry point from `CreateZoomVideoSDKObj()`. That function and `DestroyZoomVideoSDKObj` come from the header `zoom_video_sdk_api.h`. According to the API reference in the partner-built Zoom plugin (anthropics/knowledge-work-plugins), the `IZoomVideoSDK` interface itself is in `zoom_video_sdk_interface.h`, while `IZoomVideoSDKDelegate` has a separate header, `zoom_video_sdk_delegate_interface.h`.

```cpp
#include "zoom_video_sdk_api.h"
#include "zoom_video_sdk_interface.h"
#include "zoom_video_sdk_delegate_interface.h"

USING_ZOOM_VIDEO_SDK_NAMESPACE

IZoomVideoSDK* sdk = CreateZoomVideoSDKObj();
```